`include_archived` and `status` are two filters in `find_one_by` on the `anthropic_beta_deployment` data source of the Anthropic Terraform provider (public beta). `include_archived` is a Boolean that defaults to false, which excludes archived deployments; true includes them. `status` accepts `active` or `paused` and is omitted to match both. The two filters cannot be combined.

```hcl
data "anthropic_beta_deployment" "paused" {
  find_one_by = {
    agent_id = var.agent_id
    status   = "paused"
  }
}
```